**Eligibility list version** is a Claude Console setting used when a user profile is marked for Enterprise Frontier Safeguards (EFS). An Organization Admin marks a profile either through **Add user profile** on the User profiles page or by opening an existing profile and turning on **EFS eligible**. The Console preselects the newest version of Anthropic's eligibility list, so a platform that matched its customer against an older version must select that version itself.